Getting from a research question to a live study takes four steps: designing the study, writing the guide for the interviews, choosing which structured fields to capture, and launching. Claude can carry out all four once a user has explained what question they need answered. It does so through the Perspective AI connector in the Claude marketplace, which fields AI-moderated customer interviews.